"AI Fluency for small businesses", a Claude Academy course, sets a standard for what AI efficiency is for. It teaches that every efficiency gain should translate into two outcomes: better customer service and more time for high-value work. The principle is one of the key takeaways in the first lesson, alongside the definition of AI Fluency as efficient, effective, ethical and safe use of AI.